**Giving both arms of an experiment identical tools**

Two system prompts are being compared for a mortgage-calculator assistant over several weeks. The comparison is only fair if every fresh conversation sees the same functions from the remote rates server, whatever its operator changes in the meantime.

An explicit pin in the Claude API's MCP connector (beta) fixes them. The `mcp_toolset` entry in a request's `tools` array configures one Model Context Protocol (MCP) server, and it has its own `tools` field. Send `mcp-client-2026-09-15` or `mcp-client-2026-11-21`, make one unpinned request, and copy the entries from that server's `mcp_tool_listing` block into the field:

```json
{
  "type": "mcp_toolset",
  "mcp_server_name": "example-mcp",
  "tools": [
    {
      "name": "echo",
      "description": "Returns the text it receives.",
      "input_schema": {
        "type": "object",
        "properties": { "text": { "type": "string" } },
        "required": ["text"]
      }
    }
  ]
}
```

Each `name` stays as the server lists it: `echo`, with no server name attached. Pinning is itself in beta.